"We trust that organization, so why is the request getting 403?" For one call from a `limited` cloud sandbox in Claude Managed Agents (beta), trust makes no difference once the staged errors that start on December 14, 2026 arrive. The token on the request is handled as the key, and another organization's ownership of that token is enough for the rejection. This is the request that triggers a Claude Code routine.